**`CLAUDE_CODE_MCP_STARTUP_WAIT_MS`**

`CLAUDE_CODE_MCP_STARTUP_WAIT_MS` bounds how long a session's first turn waits for connecting MCP servers, and `0` disables the wait. Version 0.3.274 of the TypeScript Claude Agent SDK added it, passed via `env`:

```ts
env: { CLAUDE_CODE_MCP_STARTUP_WAIT_MS: '0' }
```

That release also ended the wait of up to 2 seconds for servers from settings files or plugins whose tools tool search defers; `options.mcpServers` servers were still awaited. Version 0.3.284 later added an exception: servers named in `allowedTools` or by an `mcp_tool` hook get up to 2 seconds even with the value `0`.